Getting "lkajsflkajsfd" back from a date tool, with no exception raised, is what happens when a nonsense format string is passed straight to Python's `strftime`. The behavior appears in a tool function written for Claude on Amazon Bedrock that does no validation of its `date_format` argument:

```python
from datetime import datetime, timedelta

def get_current_datetime(date_format="%Y-%m-%d %H:%M:%S"):
    return datetime.now().strftime(date_format)
```

Supplying "lkajsflkajsfd" as the format to this `get_current_datetime` function yields that same text as output.